**Launch checklist for a user-facing agent on the Claude API**

Work through these items before shipping an agent loop that people wait on. Find out why the slow tasks are slow first, and rerun the eval after each change.

- [ ] **`max_tokens` sits above what healthy responses need.** It is the API's per-response backstop, not a dial for speed. When thinking is on, the cap includes thinking and tool calls along with the text, and a low value can end the request with nothing written.
- [ ] **Runaway loops have a stop.** Application code caps the calls per task. Count how many recorded tasks the cap would have ended, and how many of those were answered correctly.
- [ ] **The cap comes with a warning.** One turn before the cap, a last-call message tells the model that only one call remains, so the task ends in an answer instead of a cutoff.
- [ ] **The prompt says that time matters and shows elapsed time.** These two changes target the typical task, not just the worst ones. Do not quote published gains unless your placement is the one that was measured.
- [ ] **The clock is appended, never rewritten.** Elapsed time, shown against any limit, goes after the newest user message. Earlier content stays untouched so the cached prompt prefix keeps matching.
- [ ] **The target model's migration guidance has been read.** Some models take harness text inside or straight after a tool result for a possible prompt injection, which matters for any signal the model sees.
- [ ] **SDK client settings fit the latency target.** Review both the timeout and the retry configuration.
- [ ] **Traffic leaves rate-limit headroom.** Otherwise retries after 429 responses can turn into the latency tail.